**Q: I've been going through our Claude in Slack connect and disconnect events, and I can't work out how far each one reached. Did a disconnect drop one workspace or the whole company's Slack?**

Read the `scope` field. In the Claude Compliance API's activity feed (`GET /v1/compliance/activities`), both `slack_workspace_claimed` (a connection for Claude in Slack) and `slack_workspace_claim_revoked` (a disconnection) include it, and it gives the blast radius of the event, meaning how much of Slack was affected.

- `workspace`: the claim or revocation applied to one Slack workspace.
- `enterprise_grid`: it applied to every workspace in a Slack Enterprise Grid organization.

A revocation with `scope` set to `enterprise_grid` therefore disconnected all the workspaces in that Grid organization. The field is an optional string that can be null, so a record may not have a value to read.